# Decision guide: local or remote session endpoints in the Compliance API?

Claude Enterprise organizations retrieve sessions (single conversations with Claude) from one of two Compliance API endpoint families. Responses identify the product with a `product_surface` value.

**If the session ran on a user's machine,** the usual place is the local family, `/v1/compliance/apps/sessions/local`.

**If it was Cowork in an Anthropic-managed cloud environment,** use the remote family, `/v1/compliance/apps/sessions/remote`, and look for `cowork_remote`. Sessions begun on claude.ai web or mobile fall here, as do cloud runs of Cowork scheduled tasks.

**If it was a Claude Tag session started in Slack,** go remote and look for `claude_tag` (beta coverage). This holds on a self-hosted runner pool as well as in Anthropic-managed environments.

**If it belongs to the new projects experience,** location does not decide. A project's conversation and its threads appear in the remote family as `claude_projects` (beta coverage), wherever they run.

**If it was a Claude Code cloud session or a Claude Code cloud scheduled task,** neither family returns it, unless it belongs to a project in the new projects experience. Cowork, Claude Tag, Claude Duet, and the new projects experience are the only origins of remote sessions.

**If it came from Claude in Chrome** (beta coverage), one lookup may not settle it, because such a conversation can be a local session, a remote session, or a chat.

**If you want one person's sessions,** the families differ. The remote list can be filtered by user, with IDs taken from List organization users, whereas the local list has no user filter. Listing organization-wide needs no preparation in either family.